Wind-farm planners use an assistant on `claude-opus-5-6` to launch several airflow simulations side by side. When a planner asks to stop the northern ridge run, Claude has nothing to pass to the app's `cancel_simulation` tool, because each launch was answered with just "OK".

With async tools on the Claude Messages API, the app answers a slow call at once with a running result, a `tool_result` whose `status` is `"running"`. Its `content` should say that the work is still running and include what identifies the work, such as a job ID. Claude needs that ID if another tool accepts one, as the cancel tool does here.

```json
{ "type": "tool_result", "tool_use_id": "toolu_01", "status": "running", "content": "Simulation still running. Job ID: sim-north-7." }
```

With several calls running at once, the app repeats the ID in each late result, the follow-up `tool_result` with the output. That can help Claude tell which call the output belongs to.